**A missing `return` can block a tool call**

A hook callback that reaches the end of a branch without returning a value has failed, as far as the Claude Agent SDK is concerned. The action is blocked on that path once the matcher carries `onFailure: "block"` in TypeScript (Agent SDK v0.3.317 or later) or `on_failure="block"` in Python (v0.2.177 or later). To make no decision without failing, end every such path with the empty object, `{}`.

```typescript
const checkPolicy: HookCallback = async (input, toolUseID, { signal }) => {
  if (input.hook_event_name !== "PreToolUse") return {};
  // ... policy checks that may return a decision ...
  return {};
};
```